A team lead reads that Claude Code loads only 200 lines or 25KB of a memory file and assumes that her 260-line project instructions are being cut off. She starts planning to chop them down to fit.

She has mixed up two files. The 200-line and 25KB load limit applies only to `MEMORY.md`, the index of auto memory, which holds the notes Claude writes for itself. CLAUDE.md, the instruction file that people write, follows a different rule: Claude Code skips a CLAUDE.md file that is over 4 MiB. Path-scoped rules and CLAUDE.md files in subdirectories have their own smaller per-file limit. Trimming can still help her, since CLAUDE.md files over 200 lines consume more context and may reduce how well Claude adheres to them.